**Q: How do I make MCP events stop immediately? I'm using poll for some and a stream for others.**

Both are stopped from the client. SEP-3415, the MCP Events extension proposal created 2026-10-05, describes a kill switch for each delivery mode. For poll delivery, where the client calls `events/poll` in a request/response pattern, the client simply stops polling. For push delivery, where a long-lived `events/stream` request carries events as notifications, the step depends on the transport: on HTTP, abort the request stream, and on stdio, send `notifications/cancelled`. Webhook subscriptions are stopped by a different procedure.